Questions about what a Claude Fable or Claude Mythos model can do, what changed in the API, and its availability go to different Claude Platform docs pages depending on the version. For Claude Fable 5 or Claude Mythos 5, including availability stages, fetch `https://platform.claude.com/docs/en/about-claude/models/introducing-claude-fable-5.md` (Introducing Claude Fable 5). For Claude Fable 5.2 or Claude Mythos 5.2, fetch `https://platform.claude.com/docs/en/models/fable-5-2/whats-new-fable-5-2.md` (What's New in Claude Fable 5.2).